# Architecture decision record: keep one model for a whole agent run

**Context.** Our planning agent uses Claude Fable 5.1, hands some later turns to a different model, and replays saved conversations from a second account. We are adopting Claude Fable 5.2 (`claude-fable-5-2`), released on November 9, 2026 for demanding reasoning and long-horizon agentic work.

**Model choice.** Claude Mythos 5.2 (`claude-mythos-5-2`) launched the same day at the same price, $8 USD per MTok (million tokens) of input and $40 USD per MTok of output. It was open only to organizations verified through Anthropic's verification programs, such as the Cyber Verification Program. We are not verified, so we use Claude Fable 5.2.

**Decisions.**

1. *No mid-run model switch.* At launch, no other model read thinking blocks from these two models. The API dropped the blocks on a switch and returned no error, so our error monitoring would not notice.
2. *Replay in the producing account.* Thinking blocks from both models worked only in the account that produced them or in one linked to it.
3. *Change the advisor.* As advisor tool executors, both models accepted only Claude Fable 5.2 or Claude Mythos 5.2 as the advisor. Any other pairing returned a 400 error.
4. *Audit the remaining 400 causes.* A failed prefix check with `prefix_mismatch_behavior` unset was rejected on every account, so we review where we alter `system`, `tools`, or earlier messages. The `computer_20251124` tool was rejected everywhere except Amazon Bedrock.

**Accepted condition.** Both models required 30-day data retention. Use under zero data retention was unavailable unless Anthropic expressly authorized it.